**What disappears when dynamic workflows are disabled in Claude Code?**

*If I disable workflows mid-afternoon, what breaks? And does it kill the run I have going?*

Your in-progress run survives: a workflow that had already started keeps going after you disable the feature.

What you lose is the surrounding tooling. The `/workflows` progress view, the workflow commands, and the `/workflow-authoring` skill all become unavailable. The `ultracode` keyword stops triggering a run, and `/effort` drops its **Ultracode** toggle. Since `/workflows` is where you stop a run, do that before disabling if you want the current run ended rather than left to finish.